**Q: Hi! I turned on `promptSuggestions` in my TypeScript Agent SDK app. It works nicely at first, but in longer sessions the suggestions thin out. Can I get one every turn?**

Yes, an environment variable does it. Version 0.3.349 of the Claude Agent SDK for TypeScript changed `promptSuggestions` to send fewer suggestions after 8 turns in a row with no action by the user, which fits the drop you see.

To get a suggestion after each turn, set:

```bash
CLAUDE_CODE_ENABLE_PROMPT_SUGGESTION=true
```

Without that variable, expect the reduced rate once 8 consecutive turns have passed with no user action.